Calling the Claude API from Python without writing the API key into the code starts with setting the environment variable `ANTHROPIC_API_KEY`. The SDK then has to be installed. A shell uses `pip install anthropic`, and a notebook uses the `%pip` form:

```python
%pip install anthropic
```

After installation, two lines produce a client that picks the key up from the environment:

```python
import anthropic
client = anthropic.Anthropic()
```

The object doing this work is the `anthropic.Anthropic` client of the Anthropic Python SDK.